Reviewing usage credits, an engineering manager sees that one pull request was charged for the same risk question twice. It touched files under two rules in Claude Approvals (public beta, Team and Enterprise plans), and each rule set a different value for the custom classifier's `rigor` input, a value that a rule sets for a run. The input had no `merge` key, and when `merge` is omitted each value gets a separate billed run.

Adding `merge` in `def.yml` produces one run:

```yaml
inputs:
  rigor: { values: [quick, thorough], merge: right, default: quick }
```

With `right`, the run uses the word that stands later in `values`, here `thorough`, and `left` picks the earlier word. For numbers, `min` uses the smaller and `max` the larger. With `list`, a single run receives every word that the rules asked for.